When a session can use a particular Bundle in Claude Tag, the Plugins held in that Bundle load in the session. As an example, if the Bundle `capp_011CZkZjLP1cWxj5EtMmdgbq` holds the Plugin `plugin_01JyHfbRkZvD1gW7oTqXc3Ne`, that Plugin loads in the sessions able to use the Bundle. The Claude API describes this set of Plugins with the `BetaClaudeTagBundlePlugins` object, which the beta Get Bundle Plugins endpoint returns.